A junior accountant at a design agency is looking at a company card charge and cannot decide where in the ledger it belongs. The vendor's record suggests one account, and a rule the client set suggests another.

In Claude, the Arfiti plugin's `arfiti-account-choice` skill addresses this decision. It picks the ledger account for one purchase in the Arfiti finance system. That purchase can be a card charge that the bank agent posts, or it can be a line of a supplier bill. The skill makes its choice from the records, and it ranks them in a fixed order of authority. The client rule comes first in that order, and the vendor default comes after it. In the accountant's case, the client's rule outranks the account suggested by the vendor's record.